The `agent` parameter of a Claude Managed Agents session create request (beta) accepts three forms. An agent ID passed as a plain string runs the latest version of that agent. An object with `type: "agent"` pins the session to a chosen version. An object with `type: "agent_with_overrides"` alters parts of the configuration for that one session. In the Python SDK, these values are:

```python
agent=agent.id
agent={"type": "agent", "id": agent.id, "version": 1}
agent={"type": "agent_with_overrides", "id": agent.id, "system": None}
```